**Our repo has house rules about where files live and what goes in a PR. It would get old repeating those to Claude Tag in each new bug thread. Do I have to?**

You don't. Claude Tag, which works on connected repositories from your team channel as @Claude, can be taught a repository's conventions once and can then follow them every time it works in that repository. Where files go is one kind of convention it can keep, and what a pull request must include is another. The conventions are tied to the repository, so they carry over to later work there. Still read the changed code in each pull request before anyone merges it.